Pattern 5, "Outside the hypothesis class", is a proof check from the verifier patterns file in Anthropic's math-olympiad plugin. For each example claimed to satisfy a theorem, the verifier re-derives the hypotheses from the definition instead of trusting the label. It writes out the hypothesis verbatim, checks inclusion from scratch, and watches for near-synonyms: "bounded" vs "bounded on the line", or "entire" vs "analytic on a domain". In the file's example, a theorem needs f analytic in a full disk around 0, and a natural boundary on the imaginary axis blocks that.